`BetaManagedAgentsAgentToolset20260401Params.builder()` needs three calls before `.build()` to produce a Claude Managed Agents (beta) toolset with the `auto` permission policy and no web tools. One `.defaultConfig(...)` call sets the policy, which requires Java SDK 2.63.0+. Two `.addConfig(...)` calls disable `web_fetch` and `web_search`.

```java
var toolset = BetaManagedAgentsAgentToolset20260401Params.builder()
    .defaultConfig(BetaManagedAgentsAgentToolsetDefaultConfigParams.builder()
        .permissionPolicy(BetaManagedAgentsAutoPolicy.builder().build())
        .build())
    .addConfig(BetaManagedAgentsWebFetchToolConfigParams.builder().enabled(false).build())
    .addConfig(BetaManagedAgentsWebSearchToolConfigParams.builder().enabled(false).build())
    .build();
```

Because `auto` can pause a call for approval, an unwatched run answers `deny`, and `allow` is never sent to every paused call.